**Worked Example: Matching a Project to Skills in the Databricks Plugin for Claude**

Suppose a team on Databricks has a collection of product documents and customer reviews. It wants to analyze the reviews, let colleagues ask questions of the documents, and present results in a custom application. Each part lines up with a skill in the Databricks plugin for Claude.

*Analyzing the text.* The `databricks-ai-functions` skill covers the AI Functions built into Databricks. For the reviews, the team might draw on `ai_analyze_sentiment`, `ai_classify`, `ai_summarize` or `ai_translate`, and for the documents on `ai_parse_document`, `ai_extract` or `ai_prep_search`. The skill's description also names `ai_mask`, `ai_fix_grammar`, `ai_gen` and `ai_similarity`.

*Answering questions.* Document Q&A is the job of a Knowledge Assistant (KA), one of the Agent Bricks that the `databricks-agent-bricks` skill creates. If the team later needed several agents to work together, the same skill creates Supervisor Agents for multi-agent orchestration (MAS).

*Building the application.* Data apps, analytics tools and custom interactive visualizations on the Databricks Apps platform are the territory of `databricks-apps`, so the application itself falls under that skill.

*Designing its screens.* Because the team's app is custom code in AppKit/React, `databricks-app-design` applies to the UX of its data screens. An overview page of KPIs, a report, charts, tables and a Genie/chat data assistant are all screen types that it designs, and it maps each design to concrete AppKit components.